Users on the Free plan of Claude were included when Anthropic took three products out of beta. Those products were Docs, Slides, and Design, and Anthropic said they were on every Claude plan. The news came in the post "Build live dashboards and animate explainers with Claude," which also named the two products then in beta: Claude Dashboards and Claude Motion.